# Troubleshooting: context across threads and top-level messages in Claude Tag

A session is one working context that Claude Tag runs in Slack. A single channel can hold several sessions at once, which explains the symptoms below.

**Symptom: Claude in one thread doesn't have the working state from another thread in the same channel.**
This is expected. Two threads are two separate sessions, each with its own isolated sandbox, and sessions don't share state directly. To continue earlier work, reply in the thread where it happened.

**Symptom: Claude connects a new top-level question to an earlier top-level question.**
A channel where Claude works at the top level, outside threads, carries one session for the channel itself, separate from every thread's session. It reads top-level messages and handles top-level @-mentions, so context carries across separate top-level asks.

**Symptom: a top-level mention turned into a thread.**
When a task needs investigation, tools or a longer exchange, the channel's session starts a dedicated session in a thread under the message.

**Symptom: you want a new channel-level session.**
Post this at the channel's top level, where it replaces the channel's own session:

```
!restart
```

**Symptom: Claude knows something that was discussed in a different channel.**
Memory is one possible explanation. Claude keeps notes for each channel, and the workspace notes that it saves from public channels are read in every channel in the workspace. A workspace note saved from a public planning channel is therefore read when someone tags Claude in an unrelated channel.